**What survives when a session hits its spend cap**

Files the agent wrote, the state of its tools and the whole conversation are all kept when a Claude Managed Agents session runs into its budget. The container still holds whatever was written before the cap, the status is idle, and the usage record accounts for all spending so far. There is no error to recover from and no step to repeat. In the Managed Agents beta, the stop reason that signals this preserved, paused state is `budget_reached`.